**I'm writing a switch on `action` for `org_security_control_attestation_updated`. What values exist, and should I expect real `unspecified` events?**

This Compliance API activity, which tracks an organization's attestation for a security control, defines six `action` values: `attested`, `changed`, `cleared`, `lapsed`, `renewed` and `unspecified`. You get `attested` when an administrator records an attestation for a control that didn't have one, and `cleared` when an administrator removes an attestation. As for `unspecified`, it's part of the enum but isn't used: no activity in `GET /v1/compliance/activities` is recorded with that value, which leaves five that actually occur.